Mei, deputy general counsel at a retail chain, wants NDA reviews that open with the answer, set apart the calls only a lawyer should make, and stop there. The step of returning anything to the counterparty stays with her.

Claude's example `/nda-first-review` skill has that shape. A skill is a saved workflow that Claude repeats when someone types its name. This one creates the review as a doc that starts with a recommendation, lists what needs a lawyer's decision, and ends with sources and assumptions. Its final step says not to send, sign, or forward anything. Mei gets the same limit in her own skill by including it in the message that asks Claude to save her review process: "The skill must never send, sign, or forward anything."